**A crash over a field that was never sent**

Kenji's client library throws a validation error on deliveries from a small doorbell server. The payloads are fine except that the position marker is missing altogether, and he is about to file a bug against the server.

The bug is in his parser. In the Model Context Protocol (MCP) Events extension (SEP-3415, created 2026-10-05, status Final), `cursor` is optional and nullable everywhere it appears: requests, responses and delivered payloads. An absent `cursor` MUST be treated identically to an explicit `cursor: null`. A sender MAY omit the field, and a receiver MUST NOT fail because it is missing.

The rule holds in both directions. An emit-only server with no replay history can simply never emit the field, and a client with nothing persisted can leave it out on subscribe or poll. Both remain conformant. Kenji should read a missing `cursor` as `null`.